# Comparing Paired Types in the Managed Agents API on Amazon Bedrock

Several types in the beta Managed Agents API on Amazon Bedrock come in pairs, one name with a `Params` suffix and one without. Two such pairs cover memory tools and sandbox skills.

## Memory tool configuration

`BetaManagedAgentsMemoryToolConfigParams` is a configuration override for a specific memory tool. `BetaManagedAgentsMemoryToolConfig` is the configuration for a specific memory tool with every default filled in.

| Aspect | `BetaManagedAgentsMemoryToolConfigParams` | `BetaManagedAgentsMemoryToolConfig` |
|---|---|---|
| Role | Override | Configuration with all defaults filled in |
| `name` | The tool the entry configures, with at most one entry per tool | The memory tool identifier |
| `type` | Optional, and must equal `name` | The same value as `name` |
| `enabled` | Optional boolean or null | Boolean |
| `permission_policy` | Optional or null | Permission policy for tool execution |

In both objects `type` matches `name`. The difference is that an override may leave `type` out.

## Sandbox skills

A sandbox skill is a folder of skills for the session's sandbox. Each side of this pair is a union of two types.

| Type | First alternative | Second alternative |
|---|---|---|
| `BetaManagedAgentsSandboxSkillParams` | `BetaManagedAgentsSandboxPathSkillParams` | `BetaManagedAgentsS3MountSkillParams` |
| `BetaManagedAgentsSandboxSkill`, as returned in API responses | `BetaManagedAgentsSandboxPathSkill` | `BetaManagedAgentsS3MountSkill` |

The alternatives line up by name: dropping the `Params` suffix from either member of the first union gives the matching member of the response union.